Four platforms give developers access to Claude Managed Agents. Besides the Claude API itself, there are two AWS routes, Amazon Bedrock and Claude Platform on AWS, plus Claude Models on Google Cloud (Anthropic managed). All four list the feature as beta, so the choice of platform does not change its release stage. The header value that identifies this beta is `managed-agents-2026-04-01`.